Planning to invoice each client by consumption, the founder of a white-label survey-analysis product intends to treat trace data as the ledger of every Claude API call made.

OpenTelemetry spans, the steps recorded in a trace, are not a complete record of Claude API usage, for two reasons. Their delivery is best effort, so some may never arrive. A caller can also leave out a request's spans by turning off the sampled flag in its `traceparent` header.

Spans remain useful for tracking token spend and latency and for debugging failed or slow requests. For usage figures that cover untraced calls, the founder should turn to the Usage and Cost Analytics API, which also counts requests without spans, typically within 4 hours.